**Missing creator details for a chat project**

Some Claude chat project rows show no creator or creation time. When a project was deleted before attribution was recorded, both values are null. The creator is null in one more case, which is when that person's account no longer exists. Otherwise the time is an RFC 3339 timestamp and the creator is an object holding `type: "user"`, a tagged `id` and an `email_address`. These are the `created_at` and `created_by` fields returned by `GET /v1/organizations/analytics/apps/chat/projects`, the Claude API's beta Get Chat Project Usage endpoint for Claude Enterprise organizations with a `read:analytics` key.